**Q: I've got a Bedrock API key exported in my shell as `AWS_BEARER_TOKEN_BEDROCK`. Now Terraform with the Anthropic provider just stops. Shouldn't that key be what logs me in?**

That variable is what stops the run. Claude Managed Agents doesn't accept an Amazon Bedrock API key, so the Anthropic Terraform provider stops when `platform = "bedrock"` and `AWS_BEARER_TOKEN_BEDROCK` is set. Clear it, then run Terraform again:

```bash
unset AWS_BEARER_TOKEN_BEDROCK
terraform apply
```

For Claude Managed Agents on Amazon Bedrock, the provider signs requests with AWS credentials instead. It takes them from the default AWS credential provider chain, or from the profile you name in `aws_profile`, and they must belong to the account in `aws_account_id`.